**Q: I've worked on private markets models for years. My understanding is that the Chronograph LP plugin forecasts cashflows with a Takahashi-Alexander approach. Is that right?**

Yes. In the Chronograph LP plugin, listed in the Claude marketplace, cashflow forecasting is handled by `chronograph-cashflow-forecast`, and the listing describes its method as a "Takahashi-Alexander style model." It draws its inputs from Chronograph MCP data. The forecast covers private capital cashflows at the level of the LP, meaning the limited partner or investor, and it applies to existing portfolios. An agent with the same name is described as a private capital cashflow forecasting agent for LP-level portfolio analysis, again using the Chronograph MCP and a Takahashi-Alexander style model.